When `themes` or `monitors` sits at the top level of a Claude Code plugin's `plugin.json` manifest, the key loads but `claude plugin validate` reports a warning. Both belong inside the `experimental` object, along with `evals`; the manifest shape of these three may still change. Theme files or directories listed in `experimental.themes` are used in place of the default `themes/` scan, not in addition to it.